One string is enough to point a hillclimb eval report (claude-api skill, state schema v2) at an artifact. The location may be a URL, an embedded `data:` URI, or a file path, which is read relative to the flow root. When no type is given, it is inferred from that string. The string is the `ref` field of `Attachment`, and its companions `kind` and `alt` are both optional.

```json
{ "ref": "assets/diagram.svg" }
```